Say a Claude application logged 40 requests declined by a safety classifier in a day but only 25 answers delivered by a second model. The difference of 15 is the number to alert on. Producing it takes a record of every refusal and a separate record of every response served by a fallback model, the model that receives the same request after a decline. Comparing those two counts is the recommended way to monitor refusal fallback.